**Comparison: scheduled exports and live connections in Claude for Manufacturing**

Plant data reaches the Claude for Manufacturing plugin in two ways. A scheduled export places files in a folder, while a connector links Claude to the system itself.

| | Scheduled exports | Connectors |
|---|---|---|
| Role | The designed path, not a fallback | A way to make the data fresher |
| What runs | Eleven of the twelve atomic skills, from a folder of CSVs | A live CAD connection is required for `design-space-explore` |
| Other systems | The route until a system is connected | Worked out by the `custom-connector` skill |

**Where exports fall short.** The `design-space-explore` skill generates CAD variants, so it needs Autodesk Fusion on the desktop or a CAD system connected through `custom-connector`. No fallback exists. The plugin's README states that SolidWorks, Creo, NX and Inventor have no MCP (Model Context Protocol) option, which leaves those shops without a path to that one skill. The partner skill `trade-study-report` is unaffected, because a person can fill in its variant manifest by hand.

**Moving from an export to a connection.** A maintenance system (CMMS), manufacturing execution system (MES), historian, quality system, planning tool, or different ERP or CAD system starts as an export. The user says "connect our CMMS" or names the system, and `custom-connector` finds the best available path and writes setup steps or an export specification for IT. Limble, for example, publishes its own MCP server.

**What stays the same.** On either route, the user describes the need and the matching skill picks it up. The README says that any skill about to change something pauses first, so nothing is applied, sent or written without approval.